When a skill or plugin has failed the Claude Desktop security scan and an administrator wants it allowed anyway, the setting to use is the string array `skillScanningAllowedFingerprints`. Letting projects send messages to one another is controlled by the boolean `projectMessagingEnabled`. Permitting only managed hooks is the job of the boolean `allowManagedHooksOnly`. These three first shipped in Claude Desktop v20.24353.0 (2027-01-05), and a JSON configuration places them in the `workspace` object, as in this example for hooks:

```json
{
  "workspace": {
    "allowManagedHooksOnly": true
  }
}
```